**Skipping a plugin your team's repository enables**

A repository's `.claude/settings.json` turns on a Claude Code plugin for everyone who clones it, and you want it off for yourself alone. Disabling it in `~/.claude/settings.json` has no effect against the project's `true`. You need a file that outranks the project file, which is `.claude/settings.local.json`. Add the plugin's id to it:

```json
{
  "enabledPlugins": {
    "<plugin-id>": false
  }
}
```